**Q: Ever since our admin locked down hooks in Claude Code, the monitors from a plugin I installed never start. The plugin itself still shows as installed. Bug?**

That is most likely intended behavior. If your administrator set `allowManagedHooksOnly` to `true` in managed settings, the restriction reaches beyond hooks to plugin monitors. A plugin's monitors start only when managed settings force-enable that plugin through `enabledPlugins`, and a plugin you merely installed yourself doesn't qualify. This monitor blocking requires Claude Code v2.1.310 or later.

To get the monitors back, ask the administrator to force-enable the plugin. Claude Code matches on the full `plugin@marketplace` ID, so give them the marketplace as well as the plugin name.